A platform engineer, Hassan, wants an in-house assistant that follows his company's own release process. He needs to decide the order of its steps, which tools it may touch, and what it is permitted to do. A pile of wrapper scripts has not given him that degree of control.

The Agent SDK is the option for fully custom workflows like this one. It lets Hassan build his own agents that are powered by the tools and capabilities of Claude Code, Anthropic's agentic coding tool. His three requirements match what the Agent SDK puts in the builder's hands: full control over orchestration (how the work is coordinated), over tool access, and over permissions.